**What a request needs when your organization may bill only customers**

If Anthropic has limited your organization to billing customers under Claude Platform OAuth linked billing (beta), verify three things in this order. First, the request must charge a customer, either through the customer's access token or through this setting:

```json
"billing_policy": { "bill_to": "user_profile" }
```

Second, unless the app's status is **Testing**, the user profile (the record that an organization links to) can't be linked to the organization that owns the app. Third, the profile's `access_type` must be `passthrough`. Failing any of them gets `403 linked_billing_required` from the Claude API.